Carlos is the only infrastructure person at a twelve-person startup with no cloud model provider set up. He wants the shortest possible way to make the Claude apps gateway send his team's requests straight to Anthropic.

The minimal option is an Anthropic API upstream, which is one entry in the `upstreams` list of `gateway.yaml`. It needs `provider: anthropic` and an API key from the Claude Console at platform.claude.com:

```yaml
upstreams:
  - provider: anthropic
    auth:
      api_key: ${ANTHROPIC_API_KEY}
```

Carlos can leave out `base_url`, because it defaults to `https://api.anthropic.com`. The `${ANTHROPIC_API_KEY}` reference keeps the key out of the file: the gateway resolves the environment variable at boot, and boot fails if it is undefined. The `upstreams` block is only one of five required sections, so his file also needs `listen`, `oidc`, `session` and `store`.